**Q: Three Opus versions in play: 5, 5.5, 5.6. Which direction can I move a live chat without Claude forgetting its earlier reasoning?**

Upward only. That reasoning lives in thinking blocks, which your code sends back with each assistant turn. Claude Opus 5.5 reads blocks from Claude Opus 5, and Claude Opus 5.6 reads blocks from both Opus 5 and Opus 5.5.

Every step down loses it. Opus 5.5 can't read Opus 5.6's blocks, and Opus 5 can't read blocks from either newer version. An unreadable block never causes an error: the API drops it for that request, doesn't bill it, and the model answers without it. Keep sending the whole history, because the newer model reads its blocks again when you switch back.